**`claudeCodeProcessWrapperEnabled` with preinstalled SSH host programs**

`claudeCodeProcessWrapperEnabled` must be `true` when Claude Desktop has `sshHostProgramsPreinstalled` on and SSH hosts have a corporate launcher in `processWrapper`. Set it in the same profile or policy that holds `sshHostProgramsPreinstalled`, and also in the bootstrap response or the Enterprise Admin Console if you use one. Otherwise, new sessions can start without the launcher. A launcher doesn't exempt a host from preinstalling: these hosts need both the remote server and Claude Code.